**Q: What ids do the group and user filters want on the connector usage endpoint? Also, someone changed groups halfway through a day. Do they count for the old group?**

On the Claude API's beta Get Connector Usage endpoint (`GET /v1/organizations/analytics/connectors`, Claude Enterprise plan, `read:analytics` key), `filter[]=rbac_group_id:{id}` accepts either the tagged id (`rbac_group_...`, as emitted in responses and by the spend-limits API) or a bare group UUID. A `user_id` filter takes the tagged user id (`user_...`) as emitted in responses.

As for your colleague, they do count for the old group on that day. The group filter uses time-of-usage attribution: it matches users who held the group at any point during each covered UTC day, so that day matches both the old group and the new one.